**A URI is basically a web link, so I was going to start my MCP resource addresses with `https://`. Any problem with that?**

Usually that's the wrong prefix. A resource is data that an MCP server offers for people to attach to a message, and its URI is the address that identifies it. The MCP specification says to start that address with something other than `https://`. The exception is data that an app could fetch straight from the web without going through the MCP server. For data your server retrieves itself, pick a prefix that suits the content. A workshop agenda pulled from a company's booking system, for instance, can use `agenda://`, giving the address `agenda://spring-workshop`.